# Worked example: a failed MCP Registry DNS login after key rotation

Priya publishes to the official MCP Registry (in preview) with DNS authentication for `example.com`. She replaced her Ed25519 key pair (the Ed25519 path requires OpenSSL 3.0 or later), and her next login with the `mcp-publisher` CLI failed:

```bash
MY_DOMAIN="example.com"

PRIVATE_KEY="$(openssl pkey -in key.pem -noout -text | grep -A3 "priv:" | tail -n +2 | tr -d ' :\n')"
mcp-publisher login dns --domain "${MY_DOMAIN}" --private-key "${PRIVATE_KEY}"
```

She did not generate another key or retry blindly. Fetch failures and signature mismatches come from different causes, so she read the Registry's detailed error and examined the published proof record, the `v=MCPv1; k=...; p=...` value in her TXT record.

The error was a signature mismatch, and such errors include fingerprints of the published keys the Registry tried. Compared with the key she intended to publish, they pointed to a stale record.

The login output confirmed it. Each `login dns` or `login http` run prints an `Expected proof record:` line, and because this run came after the rotation, the line held the freshly derived public key. Its algorithm, `k=ed25519`, matched her TXT record, but its `p=` value did not. Both fields have to match.

Priya added a TXT record with the expected value, waited for it to propagate and logged in. The old record did no harm in the meantime, because the Registry tries all valid published MCP keys and needs at least one record holding the public key for the private key in use. She then removed the retired MCP record and left the TXT records for other services untouched.